Compliance API support splits four Anthropic key types evenly. The Compliance Access Key (`sk-ant-api01-...`) works with it, and so does the Console Admin API key (`sk-ant-admin01-...`). The other two serve different purposes and do not work with the Compliance API. The Analytics API key is for the Claude Enterprise Analytics API. The Claude API key (`sk-ant-api03-...`), created at `platform.claude.com/keys/api-keys`, is for calling Claude models.